**Two mistakes with per-request stream timeouts in PHP**

If a timeout attached to one `createStream()` call seems to be disregarded, check the option key: the Claude API PHP SDK ignores `'transporter'` there. If instead the streamed output shows up all at once at the end, or the timeout cuts off the full stream, the Guzzle client is missing `'stream' => true`. Both problems are avoided by putting a streaming-enabled Guzzle client under `'streamingTransporter'` in that call's `requestOptions:`.

```php
use GuzzleHttp\Client as GuzzleClient;

$options = [
    'streamingTransporter' => new GuzzleClient(['timeout' => 5.0, 'stream' => true]),
];
// use as requestOptions: $options on createStream()
```